Omar operates a platform built on Claude and keeps a record for each of his customers through a C# admin tool. To find the records under some enforcement state, he has been listing them all and sorting them out himself.

The beta user profiles resource in the Anthropic C# SDK can filter for him. Version 13.18.0, released on 2026-12-07, added a filter on enforcement status when listing profiles, along with the fields `programs`, `enforcement_status` and `enforcement_actions`. It also added eligibility list methods (list, retrieve and download) and typed errors for them.

The release changed the resource's defaults as well. The beta resource stopped sending a beta value by default and took on the same fields as the generally available user profiles resource, plus `policy_attestations`. The enrollment URL method was kept, so Omar still has it after upgrading.